**`build-report.mjs --index .claude/hillclimb/`**

`build-report.mjs --index .claude/hillclimb/` produces an `index.html` that links to the report of every child flow. It serves the case where several flows of the claude-api skill's `/claude-api hillclimb` eval loop run in parallel, each in its own `.claude/hillclimb/<flow>/` directory. Index generation is a feature of the full viewer and is not part of the lite builder, `build-report-lite.mjs`.

```bash
node shared/evals/report/build-report.mjs --index .claude/hillclimb/
```